**Claude Tag and channel-owned work**

Claude Tag, the version of the `@Claude` Slack app that replaces the earlier Claude in Slack, makes work belong to the channel and not to whoever asked. For existing users, this is the visible difference in channels after the switch. The earlier app linked each person's own claude.ai account and answered as that person, whereas Claude Tag uses one identity for the team. The shift applies to channels only; one-to-one direct messages still run on the user's own claude.ai account.